A coding-education startup wants Claude to write sample solutions, save them as files, and run shell commands against them. Its courses cover several languages, and the lead developer remembers that Claude's sandbox handled only Python, so she has sketched a home-made runner for everything else.

Her memory describes the original code execution tool. Version 2 of the code execution tool, launched in beta on September 2, 2025, replaced that Python-only tool. It offers Bash command execution and direct file manipulation, and those capabilities include writing code in languages other than Python. With v2, Claude can create and change the solution files directly and issue Bash commands, so she should evaluate it before building the runner she sketched.